**Q: With `anthropic_beta_bedrock_agent`, does `tools` show only what I typed in, and which fields might be empty on a simple agent?**

The `tools` list shows more than your input: it gives the tool configurations available to the Managed Agents agent on Amazon Bedrock with every default filled in. Separately, `skills` lists the folders of skills available to the agent. As for empty values in this Anthropic Terraform provider data source, `multiagent`, the multiagent orchestration configuration, is null when the agent is single-threaded. Both `description` and `system`, the system prompt, are null until set.